A nonprofit's only programmer has a one-sentence request, "build us a volunteer scheduler," and a week full of meetings. He needs the idea turned into a plan and the work to continue while he is away.

Two of the next-layer patterns listed in anthropics/cwc-long-running-agents fit his case. The planner agent pattern uses a first session to expand a one-line ask into a `BUILD_PLAN.md` file, and the loop then runs against that plan. The unattended loop pattern caps session length and has an outer script start the next session. The cycle is to pick the next feature, build, evaluate and reset. The README gives the `ralph-loop` plugin as a reference for the unattended loop.

Both patterns appear under "Going further" and are covered in depth in Anthropic's March 2026 article "Harness Design for Long-Running Application Development."